Under 6 hours per model change is the turnaround that one Code w/ Claude Tokyo session description claims for getting signals on quality, cost, latency, errors and tokens. By that description's account, the signals came from an eval (evaluation) system that was driven by rubrics, could be replayed, and drew on real user projects for its material. The session carrying this claim is listed at claude.com/code-with-claude/session/tyo-ext-evals-for-taste.